`generateInitialLogo` is the Tier 2 logo fallback in S&P Global's funding-digest skill (anthropics/financial-services), giving 100% coverage. For companies absent from the `simple-icons` package, it uses `sharp` to render a 128×128 PNG: a gray (`BDBDBD`) circle with the company's uppercase first initial in bold white, consistent with the slide's monochrome palette.

```javascript
async function generateInitialLogo(companyName, outputPath) {
    const initial = companyName.charAt(0).toUpperCase();
    const svg = `
    <svg width="128" height="128" xmlns="http://www.w3.org/2000/svg">
        <circle cx="64" cy="64" r="64" fill="#BDBDBD"/>
        <text x="64" y="64" font-family="Arial, Helvetica, sans-serif"
              font-size="56" font-weight="bold" fill="#FFFFFF"
              text-anchor="middle" dominant-baseline="central">${initial}</text>
    </svg>`;
    await sharp(Buffer.from(svg)).png().toFile(outputPath);
}
```